**Our dashboard treats a Claude Managed Agents dream as "done" only when it says `completed`, and some rows spin forever. What are we missing?**

Two other endings. A dream (the research preview job that rebuilds a memory store from an existing store and past sessions) has three terminal states: `completed`, `failed` and `canceled`. All five `status` values are:

| `status` | What it tells you |
| --- | --- |
| `pending` | The dream was created and is queued. |
| `running` | The pipeline is processing, and `usage` updates as it goes. |
| `completed` | It finished successfully, and `outputs` holds the new memory store. |
| `failed` | The run ended with an error. |
| `canceled` | The run was canceled. |

Show the spinner only for `pending` and `running`, and stop it on any of the other three.